**Q: Enforce mode in the claude-quickstarts review crew: when does the check fail, and what do the exit codes mean?**

In enforce mode, the pull request review crew's check fails on a finding at or over the score line, as the command line's exit code says. The codes are 0 for nothing found, 1 for a finding, 2 for a run that stopped, and 3 for the cap. Enforce mode also flips the default on fixes. The crew offers them unless you set `offer_fixes = false`, whereas in observe mode, the default mode, it offers none unless `offer_fixes = true` is set and its check stays green whatever it finds.